Dana administers the developer accounts at a small publishing house and builds the team's alert dashboard. One alert came from a job that pulls down Claude's bulk-generated book blurbs, and it carried a long identifier that her dashboard filed under "unknown": `claude_code_key_creator_not_member`.

That identifier is a listed error code of the Claude API endpoint Retrieve Message Batch results (`GET /v1/messages/batches/{message_batch_id}/results`), which streams the per-request results of a Message Batch as a `.jsonl` file. The endpoint can return `claude_code_key_creator_not_member` with HTTP status 400, and the code sits in the response body at `error.details.error_code`. Dana adds a rule that matches this exact value in that field. While she is there, she adds rules for the endpoint's other two listed 400 codes, `cmek_key_disabled` and `organization_on_hold`, and keeps the "unknown" bucket for the general HTTP errors that any method can return.